**Q: Code check or LLM grader for scoring my Claude app's eval outputs? Either would work for my case.**

Choose the code check. Wherever a programmatic check exists, meaning code that can decide whether an output is right, it is preferable to an LLM grader, which is a model asked to judge the output against a rubric. Model judges are convenient and usually reasonable, but they can be gamed and can fixate on surface features. That leaves the LLM grader for qualities where no programmatic check is available. In those cases, show graded examples to the person who relies on the eval before the rubric is locked in.